**Installed a plugin for my user account, but my cloud session can't see it**

I figured user scope meant the plugin follows me everywhere in the Claude Desktop Code tab. It's missing in a cloud session, and in my WSL session too. What am I misunderstanding?

**Answer:** User scope doesn't reach that far. Claude Code plugins can be scoped in three ways: to your user account, to a specific project, or local-only. A plugin installed on your computer at user scope or local scope isn't available in cloud sessions, and using one there requires the separate install steps for cloud sessions.

WSL is a broader limit. Plugins aren't available in WSL sessions at all, so choosing a different scope won't make the plugin appear.